Bugs in etoro's new mobile app can be picked up and resolved unattended. Anthropic's customer case study on etoro, the multi-asset trading and investing platform, attributes this work to an AI system named AutoFix. Its scope as described is bugs in the rebuilt mobile app, while a separate system, AutoBuilder, carries Jira tickets through to shipped features.